# Worked example: planning a backend job that manages Zoom meetings

Suppose a developer wants a backend service that creates Zoom meetings, updates them, deletes them afterward, and reacts to meeting events. The partner-built Zoom plugin for Claude, published in Anthropic's knowledge-work-plugins repository, has a Zoom REST API reference skill called `build-zoom-rest-api-app` that speaks to each part of this plan.

**Which OAuth flow fits?** The skill assigns Server-to-Server OAuth to backend automation and User OAuth with PKCE to user-facing apps. This service is backend automation, so Server-to-Server OAuth is the match. Had the developer been building a user-facing app, the skill's pairing would point to User OAuth with PKCE instead. Both flows are covered in `concepts/authentication-flows.md`.

**Where is the meeting code?** For creating and managing meetings, the developer opens `examples/meeting-lifecycle.md`. That file walks through five stages, Create → Update → Start → End → Delete, and supplies full CRUD (create, read, update, delete) examples written in curl and in Node.js. It also includes webhook event integration, which links the meeting operations to the events that the service needs to receive.

**How does the service receive events?** Webhooks are one route that the skill lists for real-time events. According to the skill, setting them up involves CRC validation, signature verification and event handling. An example server built with Express.js, in `examples/webhook-server.md`, shows this work.

The resulting plan is Server-to-Server OAuth for access, the lifecycle example for meeting operations, and the Express.js example as the model for the webhook receiver.